Lena runs a deployment agent and had switched off the filesystem part of its sandbox through inline configuration. Separately, she lists a credentials file for the sandbox. After updating her package, the switch seems to be ignored.

Her app is built on the Claude Agent SDK for TypeScript, and release 0.3.346 changed the `sandbox` option for this combination. A `filesystem.disabled: true` value in inline `settings` no longer applies if the `sandbox` option lists any `credentials.files`. The condition is that list: the change concerns apps whose option names at least one credentials file.

Lena has to set the value in the `sandbox` option itself, the same option that holds her `credentials.files`:

```ts
sandbox: { filesystem: { disabled: true } }
```